# The Four Parts of a Claude Cookbook Notebook

The Claude Cookbooks, kept in the anthropics/claude-cookbooks GitHub repository, provide code and guides that help developers build with Claude. The repository's cookbook-audit skill has a style guide, stored at `.claude/skills/cookbook-audit/style_guide.md`, which divides a cookbook notebook into four parts: Introduction, Prerequisites & Setup, Core Cookbook Sections and Conclusion.

**Introduction.** Its purpose is to frame the notebook around the problem being solved and the value delivered. In the guide's words, "You can lead with a problem, or a value, but not with the machinery." The thing being built is not the opening subject.

**Prerequisites & Setup.** This part states what a user needs in order to succeed, and the needs are of two kinds. Software requirements include items such as python >= 3.11 or anthropic>=0.71. Non-software requirements include working knowledge of Python or familiarity with RAG architecture. The template for this part sorts prerequisites under three labels: Required Knowledge, Required Tools and Recommended.

**Core Cookbook Sections.** Every feature or concept receives a section of its own, and that section teaches through demonstration rather than documentation. Three faults are named for authors to avoid: feature dumps, over-explaining the obvious, and code without context.

**Conclusion.** The closing part maps back to the learning objectives and directs readers to other readings, links or ideas to pursue. The guide's good example recaps what was covered and then proposes next steps for real projects. Its bad example is a single sentence beginning "We've demonstrated how", which the guide faults for placing less emphasis on how readers can apply what they learned to their own context.